**Q: Zoom Meeting SDK on Electron: which version changes can break things?**

The version-drift troubleshooting guide in the Electron Meeting SDK skill of the Zoom plugin (repository anthropics/knowledge-work-plugins) lists four "drift vectors", meaning ways the dependency set can shift under a Zoom Meeting SDK Electron integration. The first is an upgrade of the Electron runtime itself. The second is a change in the Node ABI, the binary interface that native code is built against. The third is a change in the compiler toolchain used to build native addons. The fourth is an update to the Meeting SDK wrapper package. Only one of the four is the wrapper package, so the Zoom plugin's guide points you at the runtime and build tooling as well.